**Questions new contributors ask about anthropic-sdk-typescript**

The answers draw on CLAUDE.md, the contributor file of anthropics/anthropic-sdk-typescript, which is the official TypeScript SDK for the Claude API.

*May I rename an `x-stainless-helper` value that seems badly named?*
No. The values sent in that header are shared with the other Claude SDKs, and telemetry matches on them, so none of them is to be renamed.

*I am writing an error class. What does it have to expose?*
A Claude API error body carries `error.type`, `error.message` and `error.details`, with `error.details.error_code` identifying the specific failure. The rules the Claude SDKs share require that every error for an API response make all four available, regardless of its class.

*I fixed something in one platform client. Is that the only copy of the logic?*
The platform clients in `packages/{aws,bedrock,foundry,google-cloud,vertex}-sdk` each resolve credentials and each translate requests. CLAUDE.md calls them copies, as it does the stable and beta code, where a change to one side means checking whether the twin needs the same change.

*Where does my hand-written code for an unreleased API feature go?*
It targets that feature's own branch, under a rule that the Claude SDKs share with the CLI.

*That branch's history changed under me. What happened?*
Branches for unreleased features get force-pushed. CLAUDE.md gives the command for rebasing onto them:

```sh
git rebase --onto <new-base> <old-base-sha>
```